A compaction loop is the code that a developer writes for compaction on demand, a beta feature of the Claude API. The loop has two jobs: it requests a summary of the conversation and it swaps that summary in. The developer decides the timing, because compaction occurs when the request is sent. Afterward, the returned compaction block is placed first in `messages`, and the messages it summarizes are no longer sent.